Shipping skills, servers, subagents, and configuration together in one installable artifact is a need that came up in use cases for skills over the Model Context Protocol (MCP). The Skills Over MCP Working Group does not take it on and leaves it to a broader packaging effort. Its charter lists the item among the out-of-scope topics under the name plugin/bundle packaging.